**Enforcing Claude Code settings on devices run by Jamf, Intune, or Group Policy**

An IT team that already administers its machines with Jamf, Intune, Group Policy, or something comparable can use those tools for Claude Code policy too. Macs receive a configuration profile, and Windows machines receive a registry value under `HKLM`. After the initial read when Claude Code starts, it looks for updates at 30-minute intervals. Among the delivery mechanisms for managed settings, this is the MDM or OS-level policy option.